**Q: I already have endorctl on my laptop. My understanding is that the Endor Labs plugin for Claude Code checks for it first and only downloads it when it's missing. Have I got that right?**

You have. The setup skill in the Endor Labs Agent Kit plugin begins its onboarding flow by looking for an existing installation of endorctl, the Endor Labs CLI, and it downloads the tool automatically if none is found. The full flow has five steps: checking for endorctl, downloading it if missing, collecting your Endor Labs namespace, authenticating, and running security scans. With endorctl already in place, the remaining work is the namespace, the sign-in, and the scans.